A small business owner who wants tax-season materials ready for a CPA, without receiving tax advice, is the user Anthropic had in mind for one skill in its Small Business plugin. That skill instructs Claude to say early on that the output is prep material for the accountant, and to list each assumption explicitly so the accountant can change it. It is named tax-season-organizer and lives in the anthropics/knowledge-work-plugins repository on GitHub.